**Q: Solo practitioner here. I gather Legal Builder Hub leans toward the looser allowlist mode for someone my size, but still needs my OK first. Correct?**

Correct on both points. In the Legal Builder Hub cold-start interview, your team-size answer (solo, small team of 2-5, or large legal department) feeds the default mode in `allowlist.yaml`, the file the skill installer reads before fetching anything. Solo users and small teams get permissive, which flags unknown sources and asks before installing. Midsize, large, in-house and government users get restrictive, which refuses unknown sources until they are added.

The cold-start-interview skill tells Claude always to confirm the mode with you and never to write permissive without your explicit consent.